**I'd like my request hook to inject an API token and reroute some calls to an internal mirror. How do I do that with the self-hosted Agent Proxy?**

A request hook can't do either. The hook, the executable named `request` that the self-hosted Agent Proxy runs before Anthropic checks a request, has three limits on its answer: it can't add credentials to the request, it can't change the request's headers, and it can't change where the proxy sends it.

What the hook can do is decide through its exit code. Exit 0 passes the request on to Anthropic's check, exit 2 blocks it with a 403, and exit 3 sends the hook's standard output to the session as the whole response.